**Two teammates disagree about whether a Claude product is eligible for zero data retention, and both are going from memory. Who settles it?**

Your contract terms or your Anthropic account representative. Those are the places to get the most up-to-date information on which Claude products and features are eligible for zero data retention (ZDR).

For a first check, Anthropic's feature eligibility table lists which Claude API features each data handling arrangement covers. Some statuses are stated only for the present: Claude for Excel, for example, is "not currently" ZDR-eligible. When the teammates' recollections conflict, read the contract or ask the representative.